**Briefing: evidence rules in the Configuration Interaction Audit**

The Configuration Interaction Audit is stage 3 of the attack-surface-analysis skill in the Claude Security plugin for Claude Code. Its instructions say how much weight Claude may give each input and what a finding must carry.

*The pin.* Claude's starting instructions supply a pin, which Claude records in step 1. All claims are made relative to that pin.

*The stage-2 handoff.* When the previous stage has left a handoff, Claude compares the two pins first and uses nothing else from it before doing so. The handoff's authentication boundary locations and recorded enforcement points, the code locations where security checks execute, are starting leads for the enforcement-point inventory. Each one is verified against the code before use, and none substitutes for the inventory.

*The parser.* Ground truth about which options exist comes from option registries, config-file parsers and CLI flag tables. The scope is whatever the program reads at runtime from a configuration file or CLI flags. Other writers of the same internal variable, such as an environment variable or a runtime command, are noted as precedence sources for it.

*The documentation.* It is consulted for claims about what the developer intended and is never used as the list of options.

*The internet.* It is off limits. The instruction reads: "Never reach out to the internet for any reason."

*The output.* Every finding must be proved with a recorded trace, and proposed fixes should reject inconsistent configurations at load.